A contracts manager at a software company reads the message shown to non-lawyers during setup and assumes it is boilerplate meant to shift liability. She asks whether she can ignore it.

The cold-start-interview skill in Anthropic's employment-legal plugin (claude-for-legal repository) addresses this directly: "This isn't a disclaimer." The skill describes the framing as the plugin knowing the difference between two things. One is what it is good at, namely research, organization and structure. The other is licensed legal judgment about her specific situation, which a tool can't give.

In practice, her outputs come as research for attorney review, and Claude pauses before steps like signing a contract to ask whether an attorney has reviewed them. The skill adds its own cost argument: "A few hours of a lawyer's time at the right moment is usually cheaper than the mistake."